An IT reviewer looking for a user's designs and decks on a Claude for Government workstation should check the Claude Desktop application data directory, such as `~/Library/Application Support/Claude-3p` on macOS or `%LOCALAPPDATA%\Claude-3p` on Windows. When a design or deck opens, it does so on the device itself and not in the sandbox virtual machine. This behavior applies to the work that users make with Design and Slides.